**How much expert review does a Claude legal summarization evaluation involve?**

*I'm planning the test phase for our Claude API summarizer. I assumed human evaluation means lawyers grade the entire test set, and we can't afford that.*

It often covers far less than the whole set. Human evaluation means legal experts assess the quality of the summaries that Claude generated. Because that work is expensive and time-consuming at scale, it is often done on just a few summaries, as a validation check before deploying to production.

Legal experts can fill two roles in the evaluation. They create the reference summaries that metrics such as ROUGE and BLEU compare against, and they can also judge generated summaries directly. This pre-production check is separate from deployed output, which should carry a notice saying that legal professionals should review it.